A travel agent named Priya has an automated assistant that keeps getting stuck on a supplier's site, first at a puzzle that tests whether it is a robot and then at a sign-in screen. She asks whether she could pay a person to get it past those steps, and perhaps phone the hotel too.

Countersignatory, the Claude marketplace plugin where software buys a bounded human judgment, would not take these jobs. It refuses the following at intake: CAPTCHAs and bot checks, logging in or entering credentials, contacting third parties, medical, legal or financial advice, and anything sexual or involving minors. Priya's puzzle, her login and her phone call each fall into a refused category. The tasks it does accept follow its approval, verification and judgment templates.